Core Questions is Phase 2 of Bootstrap Mode in the data-context-extractor skill, part of Anthropic's Data Analyst plugin (anthropics/knowledge-work-plugins). It follows schema discovery and covers five topics: entity disambiguation, primary identifiers, key metrics, data hygiene and common gotchas. The skill tells Claude to raise these questions conversationally and not to put them to the analyst all at once.